A developer looking for the file that carries the Unity wrapper for the Zoom Video SDK needs two names, one nested inside the other. The inner one is the wrapper bundle, `ZoomVideoSDK.unitypackage`. The outer one is the archive that contains it, `unity-zoom-video-sdk-0.0.2-beta.zip`. These names come from the Unity versioning and compatibility reference in the video-sdk skill of the partner-built Zoom plugin, which lives in the anthropics/knowledge-work-plugins repository on GitHub.